A brand protection manager at a sportswear company has firm rules about who signs off on each kind of letter and which outside firms handle disputes. She wants an AI tool to follow those rules, not stand-in values, and asks what a longer setup would record.

In the `ip-legal` plugin (GitHub repository anthropics/claude-for-legal), the cold-start interview offers a full setup that its preamble puts at 15 minutes. Beyond what the 2-minute version gathers, it adds six things:

- her real enforcement posture (aggressive, measured or conservative), with the actual triggers
- an approval matrix for each letter type
- a brand watch list and watch service
- an OSS (open source software) acceptable-use policy
- an outside-counsel roster
- a portfolio register

She selects it by answering "full" when Claude asks "Quick or full?" at the start of the interview.